**Q: I'm new to this and like to come prepared. Before I try the draft-content skill in Anthropic's marketing plugin, what information should I have ready?**

A: The skill, in the anthropics/knowledge-work-plugins repository, tells Claude to gather six inputs and to ask for any that are missing before proceeding:

1. The content type, such as a blog post or case study.
2. The topic.
3. The target audience: role, industry, seniority and pain points.
4. Key messages, meaning 2-4 main points or takeaways.
5. The tone, such as authoritative, conversational or witty.
6. The length, as a word count or format constraint such as "1000 words", "280 characters" or "3 paragraphs".

Tone is optional if you have a brand voice configured.